**Showing progress while a commerce-agents tool call streams**

A host of the anthropics/commerce-agents shopping agent has two sources of progress information during a tool call. One is the call's `status` line, which it finds in the `label` of the `tool_call` event. The other is the stream of `ui_partial` frames, each holding the component still in progress. To get a frame for every visible change rather than for structural changes, a deployment of `shopping_agent_runtime` uses `eager_partial_frames`.